Claude Cowork is not the right tool for regulated workflows that need an audit trail. Activity in Cowork isn't captured in audit logs, and it isn't included in data exports either. The Compliance API does return Cowork session transcripts, but this is limited to Claude Enterprise organizations, so organizations on other plans can't retrieve the transcripts that way.